**Q: My understanding is that the chart step of the initiating-coverage skill needs some outside market data on top of the earlier tasks' files. Is that so?**

That is correct, and it affects two charts. Task 4 (Chart Generation) of the initiating-coverage skill, in Anthropic's financial-services repository, lists external market data as a required prerequisite. Chart 01 needs historical stock price data, for which the skill names Yahoo Finance and Bloomberg as example sources. Chart 34 needs historical valuation multiples, which are used for historical trend charts. The input checklist for Task 4 includes confirming that external market data sources can be accessed before any charting begins.